**Adding a model or a writable folder mid-day**

*Model list edit in the Enterprise Admin Console. Live or needs restart?*

Live, provided the device runs Claude Desktop 20.12914.0 or later. In those versions, three kinds of Claude Desktop 3P console change apply to the running app without a relaunch:

* editing the model list
* turning off Design or Slides
* adding a workspace folder that Claude can write in

The exception is when another change requires a relaunch. In that situation, the changed model list and the newly added folder wait, and users receive them once the app relaunches. So if a new model hasn't appeared on an up-to-date device, consider whether you also saved a setting that needs a relaunch.